# Design note: deciding that work is over in a Managed Agents tool loop

A TypeScript client for Claude Managed Agents (beta) has to know when to stop working on a tool call. Anthropic's reference custom tool loop (`@anthropic-ai/sdk` 1.19.0 or later) reads that from session events at three levels.

**One call.** Calls enter a map when `agent.custom_tool_use`, `agent.tool_use` or `agent.mcp_tool_use` arrives. The matching result closes them: `user.custom_tool_result` points back with `custom_tool_use_id`, `agent.tool_result` with `tool_use_id`, and `agent.mcp_tool_result` with `mcp_tool_use_id`.

**One thread.** A subagent's calls carry a `session_thread_id`. When the server closes such a call, the thread's status may be the only sign of it on the session stream. The loop therefore removes a thread's calls on `session.thread_status_terminated`, and on `session.thread_status_idle` unless `stop_reason.type` is `requires_action`.

```typescript
function dropThread(threadId: string) {
  for (const call of calls.values()) {
    if (call.session_thread_id === threadId) calls.delete(call.id);
  }
}
```

**The turn.** Idle status alone does not finish a turn. On `session.status_idle`, the `done` flag becomes true only for a stop reason other than `requires_action`, and the pending calls are cleared with it. The flag returns to false on `session.status_running`, `user.message` or `user.define_outcome`. Both `session.status_terminated` and `session.deleted` also empty the call map.

**How running work stops.** Each needed step for each call, either confirming or running, is a concurrent task holding an `AbortController`. Once a call is closed or removed, its step drops out of the needed set and its task is aborted. The same happens to an approval prompt when a different client allows the call. Leaving the loop aborts all tasks. A rejection from an aborted task is ignored, whereas a failure in any other task logs the error and calls `process.exit(1)`.